The Whenever plugin for Claude, listed in the Claude marketplace for building and managing Whenever workflow automations, includes a single connector. That connector is also named Whenever, and it connects to `mcp.whenever.dev`. It is the only item shown under "What's included" on the plugin's marketplace listing.